A head of sales sends NDAs to the legal team every week. Some come back with three precise changes, and others come back with entire paragraphs swapped for house language. He notices that he has more confidence in the first kind and is curious whether that reaction is common.

The nda-review skill in Anthropic's commercial-legal plugin, part of the anthropics/claude-for-legal repository, makes the same argument. It says: "A client who receives a surgical redline trusts that you read carefully. A client who receives a wholesale replacement wonders whether you read at all."

A surgical redline is a narrow edit, such as striking a word or inserting a phrase, while a wholesale replacement substitutes the full clause. The skill offers this trust argument in support of its instruction that Claude default to the smallest edit achieving the team's playbook position, summed up as "When in doubt, smaller."